Three parties handle inventory reports differently in an Enterprise Frontier Safeguards (EFS) customer-held Amazon S3 bucket. Anthropic's verify role has the narrowest read, restricted to files named `manifest.json` and `manifest.checksum`. Anthropic's maintenance role can fetch the reports themselves. Delivery belongs to the S3 service principal, `s3.amazonaws.com`, whose write is allowed only when it names the bucket's AWS account as source account and the bucket as source ARN and sets the `bucket-owner-full-control` ACL. All of this takes place under `inventory/` and `safeguards-data/inventory/`.